**Effort and cost on a single Claude tier**

Effort, for one fixed Claude model tier, moved cost in a consistent direction: more effort cost more in every row of both measured programs behind the staircase method, the stepwise search over a grid with tiers as rows and effort notches as columns. That ordering applies within a row only. Between tiers, the measured cost bands can overlap, so a row's position in the grid does not by itself reveal whether its cells cost more than those of a neighboring row.